**What a chat project usage row tells you**

For each Claude chat project, an administrator can learn its name (`project_name`), its tagged `claude_proj_...` identifier (`project_id`), when it was made (`created_at`) and by whom (`created_by`). The same record reports how many messages were sent on the requested day (`message_count`), how many different people used it (`distinct_user_count`) and how many different conversations it had (`distinct_conversation_count`). Such records fill the `data` array of the Claude API's beta Get Chat Project Usage response, available to Claude Enterprise organizations with a `read:analytics` key, and their type is `BetaAnalyticsProjectActivity`.